**Q: What does the MCP Auth IG actually do?**

The Authorization Interest Group of the Model Context Protocol (MCP) has three jobs. First, it surfaces authorization problems that people hit in real-world use. Second, it decides whether each problem is worth solving and whether the solution belongs in MCP at all. Third, it gives authors a reliable place to present their work and get feedback across topics. That work can be a SEP (a proposal that goes through MCP's SEP process), a draft for the ext-auth extensions repository at github.com/modelcontextprotocol/ext-auth, a prototype, or results from a deployment.